**Deleting a Managed Agents Session on Amazon Bedrock**

The Claude API beta includes an endpoint named Delete Session (Amazon Bedrock). It removes a Managed Agents session through Amazon Bedrock, and the removal is permanent. A client calls it with the HTTP `DELETE` method on this path:

```
DELETE /anthropic/v1/sessions/{session_id}
```

The path carries exactly one parameter. `session_id` is a string, and it is the unique identifier of the session that should be deleted. Because the identifier sits in the URL itself, the choice of which session disappears is made entirely by the value placed in that final path segment.

Two request headers are defined for this endpoint, and both are optional. `anthropic-version` takes a string. `anthropic-beta` takes an array of AnthropicBeta values.

When the deletion goes through, the endpoint answers with a `BetaManagedAgentsDeletedSession` object. This object serves as confirmation that the session has been permanently deleted. Two of its fields matter most to a caller:

- `type` always has the value `"session_deleted"`, which marks the object as a deletion confirmation.
- `session_id` is a string that holds the ID of the session that was deleted.

A caller can therefore compare the `session_id` that comes back with the `session_id` that it put in the path, and check that `type` reads `"session_deleted"`, to see that the intended session is the one that was removed.